The time window is one of the matching rules in Claude Code PR attribution, which links merged pull requests to Claude Code sessions for contribution metrics (public beta, on Claude for Teams and Claude for Enterprise plans). The window opens 21 days before the pull request's merge date and closes 2 days after it. Only sessions that fall inside that span count toward the pull request.